**I've got a logo file for my band. Does the Fourthwall plugin for Claude only put it on t-shirts?**

No, the range is wider than t-shirts. According to its Claude marketplace listing, the Fourthwall plugin turns a logo or image into real products, and it names t-shirts, hoodies, hats, mugs, stickers and plushies. The listing leaves the range open by adding "whatever swag / apparel you can dream up." A band logo could therefore go on a hoodie, a hat or a mug as well as a shirt. The starting material can be a logo or another image.